**Lab exercise: one streaming call, two consumption patterns (Anthropic Python SDK)**

In the Claude Messages API, `"stream": true` switches a response to incremental delivery over server-sent events, with deltas for text, tool use, and thinking. This lab reaches that behavior through `client.messages.stream`.

*Part A: live output.* Run this and watch the text appear in pieces.

```python
client = anthropic.Anthropic()

with client.messages.stream(
    max_tokens=1024,
    messages=[{"role": "user", "content": "Hello"}],
    model="claude-opus-5-6",
) as stream:
    for text in stream.text_stream:
        print(text, end="", flush=True)
```

*Part B: one finished object.* Here no events are handled, and nothing prints until the whole Message has been collected.

```python
with client.messages.stream(
    max_tokens=128000,
    messages=[{"role": "user", "content": "Write a detailed analysis..."}],
    model="claude-opus-5-6",
) as stream:
    message = stream.get_final_message()

for block in message.content:
    if block.type == "text":
        print(block.text)
```

*Discussion.* Part B streams because the SDK requires it for large `max_tokens` values, to avoid HTTP timeouts. Its `message` is identical to the return value of `client.messages.create()`. The equivalent non-streaming calls are `client.Messages.New()` in Go, `client.messages().create()` in Java and Rust, `client.Messages.Create()` in C#, and `$client->messages->create()` in PHP.

*Extension.* Repeat Part A with another model. Besides `claude-opus-5-6`, streaming works with `claude-opus-5-5`, `claude-opus-5`, `claude-opus-4-8`, `claude-opus-4-7`, `claude-opus-4-6`, `claude-opus-4-5-20251101`, `claude-sonnet-5-6`, `claude-sonnet-5-5`, `claude-sonnet-5`, `claude-sonnet-4-6`, `claude-haiku-5-5`, `claude-haiku-4-5-20251001`, `claude-fable-5-2`, `claude-fable-5-1`, `claude-fable-5`, `claude-mythos-5-2`, `claude-mythos-5-1`, `claude-mythos-5`, and `claude-mythos-preview`.